**The floor view in Claude for Manufacturing's daily production report**

The Claude for Manufacturing plugin, published in the GitHub repository anthropics/claude-plugins-official as a reference implementation that is not actively maintained, includes a skill called daily-production-report. One part of that report is the floor view: the plant's own floor redrawn as a clean schematic, with each machine's numbers placed where the machine stands. The skill's stated reason is speed of reading. A supervisor takes in "the bottleneck is the second machine in Cell B" faster from a map than from a table.

The view performs no calculation of its own. Every number on it is a row of the figures block, the set of figures that the report has already computed.

Three limits define the view. It is not live, since it shows the state at the last export and says so. It is not to scale, and machine positions are approximate. It also does not replace the OEE (overall equipment effectiveness) table, which stays below the schematic and carries the three components for every asset.

The instructions live in `reference/floor-schematic.md`, which the skill loads at step 9a. The record that it reads and writes is `../../../shared/contracts/floor-layout.md`, and its house style is the *Floor schematic* component of `../../../shared/artifact-style.md`.

A layout has to be set up first, under the rule "two turns, never one", which the plugin's `onboarding` skill and `../../../shared/approval-gates.md` also follow. Turn 1 shows the proposed layout and asks, and turn 2 saves it. A yes covers the matches that were shown, with both spellings, and nothing else. The setup turn is attended and happens once per site, starting when the user attaches a floor plan or asks for a floor view with no layout on file.